# Code review: an MCP Inspector catalog entry

A teammate proposes this server entry for a shared MCP Inspector catalog, the JSON file whose `mcpServers` object lists servers:

```json
{
  "type": "http",
  "url": "https://api.example.com/mcp",
  "headers": { "X-Tenant": "acme", "X-Api-Key": "..." },
  "metadata": { "team": "search" }
}
```

The change also sets these OAuth fields:

| Field | Proposed value |
| - | - |
| `oauth.skipIssuerMetadataValidation` | `true` |
| `oauth.revokeOnClear` | `true` |
| `oauth.onInsufficientScope` | `throw` |
| `oauth.dpop` | `false` |

**Blocking: the key in `headers`.** The Inspector saves this flat object, used for SSE and Streamable HTTP servers, to `mcp.json` verbatim. Headers are not moved to the secret store, so committing the file commits the key.

**Blocking: `skipIssuerMetadataValidation`.** With `true`, the Inspector accepts authorization-server metadata whose `issuer` differs from its URL, which weakens a security check. The default is `false`. Please justify it or remove it.

**Fine: `metadata`.** It is a default `_meta` object merged into every outgoing request, and its values may be any JSON.

**Question: `throw`.** The step-up policy for a `403 insufficient_scope` response is `reauthorize` unless changed. Is `throw` intended?

**Minor: lines that won't survive a save.** Fields equal to their default are omitted on write. `oauth.dpop`, which requests DPoP-bound tokens, is written only when `true`. `oauth.revokeOnClear`, which makes clearing the server's OAuth state also revoke the grant at the authorization server (RFC 7009), is written only when `false`. Its neighbors follow the same rule: `oauth.requestRefreshToken` (default `true`, declares the `refresh_token` grant at registration) and `oauth.scopeOnRefresh` (default `false`, adds `scope` to refresh-token requests). Expect the alias `"http"` to come back as `"streamable-http"`.